An esports organization nudges new coaches who haven't joined its Claude Enterprise (claude.ai) organization. The reminder job also sends its own "you've been invited" email and guesses a deadline by adding some days to the send date.

Both workarounds can go. Creating an invite with the Admin API's `POST /v1/organizations/invites` sends the invitation email. The deadline is the invite's `expires_at`, which the server assigns.

An invite begins as `pending`. If the coach accepts, it reads `accepted` and the coach is now a member. If `expires_at` passes first, it reads `expired`.

The job can therefore check `GET /v1/organizations/invites/{invite_id}`, remind people only while the invite is `pending`, and quote the real `expires_at` in the message. An Enterprise Admin API key needs `write:members` to create the invite and `read:members` to read it.